**Q: When I send plain text to Notion, I can skip `type` and all the annotation flags, can't I?**

Yes. Notion stores most text as an array of rich-text objects, and the notion-api skill in Anthropic's claude-tag-plugins repository gives this minimal form for writing:

```json
[{"text": {"content": "..."}}]
```

It works because `type` defaults to `text` and the annotations, such as bold or italic, default to off.

Reading depends on what you need. Use `plain_text` when you only want to display the text. If the structure matters, read `.text.content` together with `.annotations` instead.